**Noise floor as a function of total runs**

The noise floor of a pass-rate eval is the rough amount its score can wobble by chance. For an eval of a Claude-powered app it is about `1/sqrt(n·reps)`, where `n` is the number of cases and `reps` is how many times each case is repeated. Only the product of the two enters the formula. With 25 cases and 2 reps the product is 50, and one divided by the square root of 50 is about 0.14, or roughly ±14 points.